**Decision guide: list, stream, or both for Managed Agents events in PHP**

The PHP SDK's beta Managed Agents API offers two ways to read a session's events. The choice depends on whether the application needs the past, the live activity, or both.

**List when polling is enough.** Iterating the event list returns each event with fields such as `type` and `id`, with no stream held open.

```php
foreach ($client->beta->sessions->events->list($session->id)->pagingEachItem() as $event) {
    echo "{$event->type}: {$event->id}\n";
}
```

**Stream when following new work live.** `streamStream()` delivers server-sent events, but only those that occur after the stream opens, so it should be opened before a user message is sent. It requires a streaming Guzzle transporter, since the default buffered PSR-18 client never returns for the open-ended stream; other calls keep the default client.

```php
$streamingClient = new GuzzleHttp\Client(['stream' => true]);
$stream = $client->beta->sessions->events->streamStream(
    $session->id,
    requestOptions: ['transporter' => $streamingClient],
);
```

**Combine them when reconnecting mid-session.** The sequence has three steps:

1. Open the stream, which starts buffering.
2. List the history and store every event ID.
3. Iterate the stream, skipping stored IDs.

Listing first and opening afterwards would leave a window in which an event is too late for the list and too early for the stream. Opening first can produce overlap instead, and the stored IDs remove it so that each event is handled once.

**In any streaming loop, read the stop reason.** A `session.status_idle` event ends the loop only if `$event->stopReason->type` is something other than `requires_action`; the client then calls `$stream->close()`. A `requires_action` stop means that calls are paused for the client, which keeps streaming and answers each one at its own event.